# Organization plugins in the Anthropic Go SDK

The Anthropic Go SDK (anthropic-sdk-go) manages an organization's plugins through a beta service reached at `client.Beta.Organization.Plugins`. The service has five methods of its own, named New, Get, Update, List and Delete. It also has three sub-resources, named Versions, InstallationSettings and Shares. Every one of these calls lives under the path `/v1/organizations/plugins`. Each method takes a `context.Context` first and returns an `error` alongside its result.

Two of the five methods act on the collection, so they need no plugin ID. `New` accepts `anthropic.BetaOrganizationPluginNewParams`, sends POST /v1/organizations/plugins and hands back the created `*anthropic.BetaPlugin`. `List` accepts `anthropic.BetaOrganizationPluginListParams`, sends GET to that same collection path and returns a cursor page of type `*pagination.PageCursor[anthropic.BetaPlugin]`.

The other three methods act on one plugin, which is named by a `pluginID` string placed after the context. All three use the path /v1/organizations/plugins/{plugin_id} and differ by HTTP verb:

| Method | Verb | Parameter type | Result |
|---|---|---|---|
| `Get` | GET | `anthropic.BetaOrganizationPluginGetParams` | `*anthropic.BetaPlugin` |
| `Update` | POST | `anthropic.BetaOrganizationPluginUpdateParams` | `*anthropic.BetaPlugin` |
| `Delete` | DELETE | `anthropic.BetaOrganizationPluginDeleteParams` | `*anthropic.BetaDeletedPlugin` |

Two details in the table deserve attention. An update travels as a POST to the plugin's own path, which is the same verb that creation uses on the collection path. Deletion is the only single-plugin call whose result is not a `BetaPlugin`, so a variable typed `*anthropic.BetaPlugin` cannot hold what `Delete` returns.

```go
plugin, err := client.Beta.Organization.Plugins.Get(ctx, pluginID, getParams)
deleted, err := client.Beta.Organization.Plugins.Delete(ctx, pluginID, deleteParams)
```

In this snippet, `getParams` and `deleteParams` are values of the parameter types in the table.